With the FDA meeting already on his calendar, a clinical operations manager is building a checklist of everything else that must happen before a study goes ahead.

The clinical-trial-protocol-skill in anthropics/life-sciences gives such a list in its disclaimers. Besides the FDA Pre-Submission meeting, the skill marks six items as required before proceeding with a clinical study:

- Biostatistician review and sample size validation
- IRB review and approval
- Clinical expert and regulatory consultant engagement
- Legal review of the protocol and the informed consent
- Site investigator review and input
- Sponsor completion of all [TBD] items in the protocol

The skill describes the protocol it generates as preliminary, not as an approval or professional advice. For the last item, the manager's checklist assigns every remaining [TBD] entry to the study sponsor.